**Briefing: people, markings and approvals in the commercial-legal practice profile**

*Subject:* the practice profile that the cold-start interview writes for the commercial-legal plugin in Anthropic's claude-for-legal repository.

**Who the user is.** The role field takes one of three values: lawyer / legal professional, non-lawyer with attorney access, or non-lawyer without attorney access. An attorney contact (name, team or outside firm) is filled in when the user is a non-lawyer.

**How output is marked.** The role determines the work-product header placed at the top of every analysis, memo, review or assessment that the plugin generates. A lawyer gets:

`PRIVILEGED & CONFIDENTIAL — ATTORNEY WORK PRODUCT — PREPARED AT THE DIRECTION OF COUNSEL`

A non-lawyer gets:

`RESEARCH NOTES — NOT LEGAL ADVICE — REVIEW WITH A LICENSED ATTORNEY, SOLICITOR, BARRISTER, OR OTHER AUTHORISED LEGAL PROFESSIONAL IN YOUR JURISDICTION BEFORE ACTING`

Two cautions apply. The header comes off externally facing deliverables, such as counterparty-facing redlines and stakeholder summaries forwarded outside legal. The correct marking also needs to be confirmed for the jurisdiction and the matter.

**Who approves what.** Escalation is laid out as a table with four columns: who can approve, what they can approve without escalation, whom they escalate to, and by what channel. Below it come any dollar thresholds the user mentioned and a list of automatic escalations that apply regardless of dollar value, with unlimited liability and unfavorable IP as examples.

**How work is handed along.** With `confirm_routing: true`, the plugin confirms its routing decision with the user; setting it to false skips that step and proceeds automatically. A separate `closing_action` setting stores the instruction the user wants added to each NDA triage output.